**Q: Which tokens count as a connection's "OAuth tokens" in Claude Platform OAuth? And does every connection get a refresh token?**

The phrase covers two tokens. In Claude Platform OAuth (beta), a connection is the record of a link to your app, and its OAuth tokens are the access token that `auth.claude.com` returns for it and the refresh token that `auth.claude.com` returns with `offline_access`. So the refresh token is tied to `offline_access`, and you shouldn't expect one on every connection. The client assertion isn't among these tokens: that JWT is signed by your own identity provider and serves to authenticate your OAuth app.